Standard (30-day) data retention belongs on the Claude workspace for customers who don't qualify for zero data retention (ZDR), and it must be absent from the workspace for customers who do. A mistake here is silent, since requests don't return an error for a wrong setting. Have an organization admin inspect both workspaces on the Data retention page of the Claude Console (platform.claude.com/data-controls/retention), switching between them with the dropdown menu at the top if the page has one. Standard retention on the eligible customers' workspace is a reason to contact your account team.